Claude had sent Gregor a protein structure as a `.cif` file, but the docking script his lab uses only reads PDB format. He was about to hunt for a converter elsewhere.

Claude Science can do the conversion from the chat. On a computer, Gregor opens the `.cif` file that Claude sent, selects **Download**, and then selects **PDB**. Two conditions apply. The structure can have at most 35,000 atoms, so a very large complex falls outside what this conversion handles. And converting needs Claude Science added on a paid plan: someone on the Free plan can view a protein's `.cif` file in 3D but can't convert it. On a Team or Enterprise plan, **Artifacts** must also be turned on.